**I keep seeing `PermissionListResponse` in the Compliance API reference for roles. Despite the "List" in its name, I think it describes a permission that a role gives, not the role itself. Do I have that right?**

Yes. The Claude Compliance API reference page for role permissions describes the `PermissionListResponse` object in these words: "Permission granted by a role." So it represents a permission, not a role. The object is documented on the same Permissions page as the List Compliance Role Permissions endpoint, `GET /v1/compliance/organizations/{org_uuid}/roles/{role_id}/permissions`, which lists the permissions granted by the role named in `role_id` within the organization named in `org_uuid`.